**Timeline of a Social Studies Differentiation Request**

Anthropic's `k12-lesson-differentiation` skill lays out what Claude should ask and assume at each stage of tiering a social studies lesson.

**Before generating.** Under rule R8, if the teacher has not specified tier scope, Claude asks one combined question: are below / at / above grade-level the right three tiers, and are there specific learner needs such as ELL students, IEP accommodations or reading levels? When scope is already specified, Claude applies defaults silently and proceeds.

**While generating.** Unspecified settings take default values: three levels (below, at, above), the full lesson with all phases and the exit ticket, and sentence stems plus a vocabulary glossary in all three worksheets as Universal Design for Learning (UDL) features. Without formative assessment data, these tier profiles are assumed:

- Below students likely have content vocabulary gaps and have not internalized a sourcing routine, so they get a guided annotation frame and a word bank.
- At students have core vocabulary mostly in place and apply sourcing and contextualization with prompting.
- Above students handle grade-level text independently, apply sourcing and contextualization with some independence, and are ready for corroboration or multi-source tasks.

**While writing the teacher plan.** The plan is limited to 3 pages, roughly 1,200 rendered words. Tier sections and the overview are tightened first, and "Why this works (1)" and "Why this works (2)" cannot be dropped to fit.

**After generating the default plan.** Claude asks: "Do you have any recent signals about where students are — a vocabulary check, a prior sourcing task, or exit ticket results?" The skill treats the answer as a useful refinement and does not require it. Such data mainly confirms whether vocabulary or the sourcing routine is the barrier to weight more heavily, and it rarely changes the scaffold type entirely.